A trust rule pinned to what looks like one Slack channel's subject can end up admitting Claude Tag identity tokens from other channels. The cause is a shared agent: some subjects (`sub` values) name an agent used by several channels, and the rule matches all of them. Reading the subject from received tokens or logs gives no notice of this. Copying it from the channel's page in the Claude Tag console does, because the page shows "Roles that trust this sub value are open to other channels too" when the subject is a shared one.